Forgetting to forward a work item's per-session `secret` to the worker makes the work item fail in self-hosted Claude Managed Agents (beta). The same symptom appears if your organization does not have memory stores enabled for self-hosted sandboxes. Passing the secret along is the first fix; should the failure persist on a worker that does both polling and session execution in a single process, support is the next step. The log line to search for is `the work item carried no sessions token`, which the Go SDK reports as `ErrSessionMemoryNoToken`.